**The `model.complete` event in Claude Code mods**

`model.complete` is the event a mod hooks to inspect or change the model requests of other mods. When the request has a text `prompt` and uses neither the `tools` nor the `from` option, the event object `e` exposes these fields:

- `e.prompt`: a string in every case. For an array of blocks, their text is concatenated in order.
- `e.system`: a string assembled by the same rule, missing if the caller gave no `system`.
- `e.promptBlocks` and `e.systemBlocks`: the original arrays, each set when the caller used an array for that field.